**Q: Which version and beta headers go with the Claude Tag Get Bundle call, and are they mandatory?**

Get Bundle (`GET /v1/organizations/claude_tag/bundles/{bundle_id}`), the beta Claude API endpoint that retrieves one Claude Tag Bundle, accepts two headers that are both marked optional. `anthropic-version` is a string, and `anthropic-beta` is an array of `AnthropicBeta` values. Anthropic's example request for this endpoint sends both of them:

```
anthropic-version: 2026-10-21
anthropic-beta: experimental-claude-tag-2026-10-21
```

Those two values are the ones to copy if you want your request to match the example. A Bundle is a named set of access that Claude can use in a Slack channel or workspace.